Whether an MCP App can capture video or audio in Claude's mobile apps depends on the platform. Android gives these in-conversation interfaces no access to the camera, the microphone, or location. On iOS, camera and microphone use is possible after the user grants it, unless the view is one Claude allows to embed a site, in which case both are unavailable. The iOS request is made by listing the camera or microphone in `_meta.ui.permissions`.